# The life of a Message Batch in the Claude API PHP SDK

A Message Batch groups several Claude API message requests into one submission. In the PHP SDK the work has three stages: creating the batch, waiting for it to end, and reading its results.

**Creation.** The method is `$client->messages->batches->create()`. Its named argument `requests:` receives an array, and each element of that array describes one request. An element has two parts: a `customID`, the identifier you give the request, and `params`, an array holding the message parameters such as `model`, `maxTokens` and `messages`.

```php
$batch = $client->messages->batches->create(requests: [
    ['customID' => 'req-1', 'params' => ['model' => 'claude-opus-5-6', 'maxTokens' => 1024, 'messages' => [...]]],
    ['customID' => 'req-2', 'params' => [...]],
]);
```

The `[...]` marks stand for content that the application supplies.

**Waiting.** The returned `$batch` carries an `id`. Your code passes it to `$client->messages->batches->retrieve($batch->id)` repeatedly and inspects `processingStatus` on each response. Polling stops when `processingStatus === 'ended'`.

**Reading.** Once the batch has ended, a `foreach` loop over `resultsStream()` yields the result entries:

```php
foreach ($client->messages->batches->resultsStream($batch->id) as $entry) {
    echo $entry->customID, "\n";
}
```

All three methods live on the same object, `$client->messages->batches`. After creation, the batch ID is the value that both `retrieve()` and `resultsStream()` take as their argument.